A long comma-separated list of column names sits on one line of Tariq's prompt in Claude Code, and he needs to fix the fourth entry. Moving word by word overshoots, and he loses his place.

Character jumps in Claude Code's vim editor mode, enabled via `/config` → Editor mode, suit this job. In NORMAL mode, `f{char}` jumps to the next occurrence of a character and `F{char}` to the previous one. `t{char}` stops just before the next occurrence, while `T{char}` stops just after the previous one. All four look only at the current line.

From the start of the line, Tariq types `f,` to land on the first comma. `;` repeats the last f/F/t/T motion, so two presses bring him to the third comma. If he goes too far, `,` repeats the motion in reverse.